**The `onLost...RightsNotification` callbacks in the Zoom Windows Meeting SDK**

`onLostCreatorRightsNotification`, `onLostAdminRightsNotification`, `onLostAttendeeRightsNotification`, `onLostDataHelperRightsNotification` and `onLostAssistantRightsNotification` are the callbacks of `IMeetingBOControllerEvent` that signal the removal of a breakout room role. None of them takes an argument. In the partner-built Zoom plugin's example listener, from Anthropic's knowledge-work-plugins repository, each callback sets the stored interface pointer for its role to `nullptr`:

```cpp
void onLostAdminRightsNotification() override {
    std::cout << "[BO] Lost ADMIN role" << std::endl;
    m_boAdmin = nullptr;
}
```